**The server blocked a command I know is fine. Can I force it through by sending an approval?**

My Claude Managed Agents tool is on `auto`. I sent `user.tool_confirmation` with `"allow"` for the blocked call and got a 400.

**Answer:** No, and the 400 error is expected. In Claude Managed Agents (beta), the API accepts a `user.tool_confirmation` only for an event whose `evaluated_permission` is `ask`. It rejects a confirmation for any other event with a 400. That covers calls the server denied under `auto`, the policy in which the server decides whether to allow, deny, or ask. Your client cannot override those denials.

Check `evaluated_permission` on the tool-use event before confirming. If you want a tool's calls to wait for your decision every time, configure `always_ask` on it.